**Browser download got cancelled, not broken. How do I report it?**

Use `download_failed`, which covers both cases. In the Claude Messages API, this entry in the `state_changes` array of a `browser_state` block reports a file download that failed or was cancelled during the browser toolset call. None of the four state change types is specific to cancellation. Include the `download_id` and the `url`. The optional `error` string, up to 4096 characters, holds the failure or cancellation detail when you know it, and you can omit it when you don't.

```json
{
  "type": "download_failed",
  "download_id": "dl-2",
  "url": "https://cdn.example.com/data.csv",
  "error": "Download cancelled"
}
```